An educator with roughly an hour and a half to spend, who also wants a badge at the end, can get both from one Claude Academy course. The completion badge is earned through a final assessment, which becomes available after the course is finished. That 1.5-hour course, which includes a single quiz, is "AI Fluency for educators".